**Engineer's work log: first day wiring a dashboard to Claude Enterprise**

**09:10.** The dashboard has to report on our organization, which is managed in claude.ai. For a Claude Enterprise organization the credential is an Enterprise Admin API key. It is what the Admin API and the Compliance API take, along with every other API on the Enterprise Admin API key scopes page.

**09:40.** The dashboard needs only `read:analytics`. A key with that single scope is also called an Analytics API key, which explains the term in the ticket. The parallel term, Compliance Access Key, means a key holding just Compliance API scopes.

**10:05.** Blocked on a prerequisite. Access to the Claude Enterprise Analytics API has to be in place before a `read:analytics` key is created. Noted for future projects that Compliance API scopes have a similar order: enable the Compliance API, then create the key.

**14:20.** Access is sorted. Sat with Noor, our primary owner, since an organization owner can't select this scope. She signed in to claude.ai and opened https://claude.ai/admin-settings/api-access, which is **API** under **Organization settings**. In the **Keys** section she clicked **Create key**, typed `usage-dashboard` as the name, selected `read:analytics`, and clicked **Create**. No further confirmation was needed. The extra **Confirm and create key** click is for keys that include `delete:compliance_user_data`.

**14:25.** Noor put the `sk-ant-api01-` secret in the secrets manager right away, because the full value is shown only once.

**15:00.** The dashboard sends the key as `Authorization: Bearer <credential>`. The `x-api-key` header would have worked for this key as well.